Ken keeps a spreadsheet that rates Model Context Protocol (MCP) add-ons as finished or unfinished, one row per GitHub repository. He guesses each rating from the repository's name and expects a rename to tell him when something matures.

That method fails under SEP-3392 (Extension Lifecycle, created 2026-09-25). An official MCP extension lives in an `ext-<area>` repository, and such a repository MAY group related extensions. The extensions in one repository MAY be at different maturity stages, so a Stable extension and an Experimental one can sit side by side. The name of an `ext-<area>` repository shows no stage, and it stays the same when a stage changes.

Ken needs one row per extension. For each, he reads the stage from the directory that holds its specification inside the repository: `specification/experimental/`, `specification/beta/` or `specification/stable/`.